A small logistics company exposes thirty shipping operations to an AI assistant, and dispatchers complain that the list is a wall of similar-looking text. Tomás, who maintains the server, has started putting emoji at the front of each name so that people can tell entries apart.

The Model Context Protocol (MCP) specification, version 2026-07-28, has a standard field for this purpose: the `icons` property. A server uses it to expose visual identifiers for its resources, tools, prompts and implementations. Icons give a user interface visual context and make the available functionality easier to discover. Tomás can remove the emoji and supply an array of `Icon` objects, each with a required `src` URI:

```json
"icons": [
  { "src": "https://example.com/icons/track-parcel.png" }
]
```

Clients that display these images MUST treat them as untrusted input, accepting only HTTPS or `data:` URIs and verifying that the URI shares the server's origin.